**`"enabled"`: accepted, deprecated or rejected**

`"enabled"` is the `thinking.type` value that turns on extended thinking, the fixed-budget thinking mode of the Claude API. Its result depends on the model that receives it:

| Model | Result of `"enabled"` |
| --- | --- |
| Claude Opus 4.6, Claude Sonnet 4.6 | Works, but extended thinking is deprecated |
| Claude 4.7 and later, such as Claude Opus 5.6 | 400 error |

Both rows call for the same action: migrate the request to adaptive thinking, which sets `thinking.type` to `"adaptive"` and controls depth through `output_config.effort` in place of `budget_tokens`.